Someone who hands a research job to an agent built on the Claude API keeps waiting through the first call, the tools that run after it, the next call and every later step until the job ends. Logging how long any one response took captures a fraction of that experience. The figure to track is whole-task time: each call in the agent loop together with all that happens in the gaps between calls.